Dropping the credit token because of a temporary outage would mean paying the normal price for no reason. When the Claude API can't redeem a refusal's token for the moment, the token is kept, and the SDK repeats the request without help from the application. Moving to the next, simpler retry is the response to a 400 rejection only. In the fallback credit beta (`fallback-credit-2026-07-01`), the temporary condition arrives as a 529 error reporting that redemption is temporarily unavailable.